# Code review: a Claude API webhook handler that drops session events

This Python function receives a Claude API beta webhook payload (a `BetaWebhookEvent`) already parsed from JSON into a dict. Here `seen` is a set and `update_view` is the application's own function.

```python
def handle(event):
    data = event["data"]
    if data["id"] in seen:
        return
    seen.add(data["id"])
    update_view(data["type"], data["id"])
```

**The duplicate check uses the wrong `id`.** Inside `data`, `id` is the ID of the resource named by the prefix of `data.type`. For `session.created`, `session.pending`, `session.running`, `session.idled`, `session.requires_action`, `session.archived` and `session.deleted`, that resource is the session. Once one event for a session has been handled, this code discards all later ones for the same session. The identifier meant for idempotency is the top-level `event["id"]`, which is unique to the event.

**The resource is read from a deprecated field.** The `id` inside `data` is deprecated in favor of the field named for the event's resource. Each of the seven session events above carries `session_id`, the ID of the session that triggered it.

**Threads are not identified.** The events `session.thread_created`, `session.thread_idled` and `session.thread_terminated` include `session_thread_id`, the ID of the session thread the event refers to, in addition to `session_id`. The handler never passes it along.

Suggested version, in which `update_view` takes the thread as a third argument:

```python
def handle(event):
    if event["id"] in seen:
        return
    seen.add(event["id"])
    data = event["data"]
    if data["type"].startswith("session."):
        update_view(
            data["type"],
            data["session_id"],
            data.get("session_thread_id"),
        )
```